An engineer building a publishing pipeline wants one model to write translations and a second to catch mistakes before anything goes live, and she is looking for a real deployment arranged that way. Reversia, a translation platform for Shopify merchants, used this two-model setup at the time of Anthropic's case study. Claude Sonnet 4.6 served as its primary translation model. Claude Haiku 4.5 then ran a secondary quality-check pass on all translated content, flagging inconsistencies before publication. The check covered all translated content rather than a sample, and it came ahead of publication to shoppers. The lineup was not meant to be final: when the case study was written, the Reversia team planned to upgrade to Opus 4.7.